The grader in Claude Managed Agents evaluates a session's output when the session has a rubric, a set of criteria defining what done looks like. It is separate from the working agent and runs in its own context window. Claude reads the grader's feedback, goes back in to fix what it missed, and resubmits, iterating until the criteria are met. In one website optimization demo, this loop raised the Lighthouse score to 96.